**Am I right that Lumen, the code search plugin from Ory Corp, needs a hosted cloud service and an npm install to work with Claude?**

No, its Claude marketplace listing says the opposite. Ory Corp's Lumen is described there as local semantic code search, and the description closes with "no cloud, no npm." By that account, the plugin depends neither on a cloud service nor on npm, the JavaScript package manager. The tools the listing does name are Ollama or LM Studio for creating embeddings and an MCP (Model Context Protocol) server that gives Claude access to the vector search. The local, cloud-free and npm-free claims come from the Lumen listing itself.